Zero Data Retention (ZDR) arrangements do not extend to Agent Skills on the Claude API. Skills are organized folders of instructions, scripts, and resources that run through the code execution tool, and the feature is not eligible for ZDR. Both the Skill definitions and the execution data are retained according to Anthropic's standard data retention policy.